An AWS bill can cover Claude usage across different models and features and still show just one line for it, counted in Claude Consumption Units (CCUs). Behind that line, Anthropic has priced the tokens in USD at the standard Claude model pricing rates for each model and feature, applied any negotiated discount, and converted the dollars at $0.01 USD per CCU, so $40 becomes 4,000 CCU. Hourly reporting of that quantity to AWS Marketplace is how Claude Platform on AWS bills.